The `memory/` directory is the full storage tier in the memory-management skill of Anthropic's productivity plugin (anthropics/knowledge-work-plugins). A person is recorded in `glossary.md` plus `people/{name}.md`, and a project in `glossary.md` plus `projects/{name}.md`. The complete list of acronyms and terms and all nicknames sit in `glossary.md`. CLAUDE.md, the short working-memory file, shows a nickname in its Key People list only when the person is among the top 30.